A chat interface built on Claude Managed Agents might offer a send button and a stop button, and each maps to its own event type. When the person submits text, the application passes it to the session as a `user.message` event. When the person presses stop while the agent is still running, the application sends `user.interrupt`. The two events share a destination, the session's `POST /v1/sessions/{id}/events` endpoint.